**One row per person per day**

Once timesheets have been pulled, whether from Gusto, QuickBooks Payroll or an upload, they are put into a single shape in which every worker gets one line for each day. The fields are date, in, out, break, regular hours, overtime hours and PTO, with a job or class added for businesses that track labor to jobs. This layout is specified by payroll-prep, the payroll skill in Anthropic's small-business plugin.